Server-side `fallbacks`, the Claude API beta parameter that re-runs a refused request on another model, is not accepted everywhere. The Batches API rejects it. It is unavailable on Amazon Bedrock, Vertex AI and Microsoft Foundry, and Anthropic's documentation does not list it for Claude Platform on AWS. On those cloud platforms, a TypeScript SDK application registers the client-side `betaRefusalFallbackMiddleware` on its client instead of sending the parameter.